Signed in as an administrator, the founder of a sheet-music marketplace assumes her script can give a deployment pipeline organization-wide power over the Claude setup. The script handles ordinary workspace-level grants, so she expects to change a single field.

This grant can't be scripted. In Workload Identity Federation (WIF), a federation rule lets an identity provider's JWTs mint tokens that act as a service account, and its `oauth_scope` says which scope applies. Through the Claude Admin API, OAuth-authenticated callers may create or modify only rules scoped `workspace:developer` or `workspace:inference`. Any other scope, such as `org:admin` or `workspace:manage_tunnels`, calls for the Claude Console.

A second requirement applies to her case: a rule with `oauth_scope: org:admin` must target a service account whose `organization_role` is `admin`. She sets that role with an interactive token from her own login or in the Console, then creates the rule in the Console.